`client.beta.agents.create(...)` accepts a `name`, a `model` and a `tools` list, and it returns the new Claude Managed Agents (beta) agent. This Python SDK example gives the agent one custom tool:

```python
from anthropic import Anthropic

client = Anthropic()

agent = client.beta.agents.create(
    name="Release Agent",
    model="claude-opus-5-6",
    tools=[
        {
            "type": "custom",
            "name": "deploy",
            "description": "Deploy a Git branch to staging",
            "input_schema": {
                "type": "object",
                "properties": {
                    "branch": {"type": "string", "description": "Branch name"},
                },
                "required": ["branch"],
            },
        },
    ],
)
print(agent.id)
```

The printed `id` begins with `agent_`. Save it, because the next step is creating a session for this agent.